**Azure Monitor versus Azure Log Analytics: which one do I open when something seems off with Claude in Microsoft Foundry?**

Pick by the question you are asking. Azure Monitor tracks API usage, latency, and error rates, so it suits questions such as whether Claude calls have slowed down or whether failures are climbing. Azure Log Analytics is for querying and analyzing request/response logs, which fits a closer look at the calls themselves.

An investigation can use both: spot a rise in errors in Azure Monitor, then query the logs in Log Analytics. Azure's logging services are configured within your own Azure subscription, and spending is covered by a third tool, Cost Management.